**Can we keep one shared EFS bucket for customers who apply straight to Anthropic?**

No. On that path, each customer holds their own bucket and key. It applies only when Anthropic has told you, the company serving Claude to those customers, that they apply directly for Enterprise Frontier Safeguards (EFS).

Your eligibility work also goes away there. On other paths that require eligibility, you would check each customer on your own systems and mark their user profile, the API record that separates their requests from everyone else's. With direct applications you do neither. The bucket receives the customer's Sealed Safety Data (encrypted copies of prompts and responses), and since they hold it, their team reviews Safety Cases. EFS for customer traffic is in beta.